`new Client(openTelemetry: false)` creates an Anthropic PHP SDK client whose OpenTelemetry spans are turned off. The `openTelemetry` named argument, which can also take an array of tracing options, accepts the boolean `false` for this purpose. Its reach is a single `Anthropic\Client` instance: the setting applies to the client it is passed to, and it is chosen separately for each client you construct.

```php
use Anthropic\Client;

$quietClient = new Client(openTelemetry: false);
```